Priya, a freelance developer, signed up on a Monday to build a recipe-suggestion tool with Claude. She created her Claude Console organization, opened her editor, and assumed she could begin sending requests right away. One step was still missing.

The Claude API and Workbench both require usage credits in the organization's balance. Usage credits are the prepaid funds that an organization buys before it uses the API, so Priya's next task is to add them. She fills out some additional information about her organization and her use case, enters her payment details, and funds the account. After the purchase, she is ready to use the Claude API in a commercial application such as her recipe tool, and Workbench becomes usable too.